**Just updated Claude Code. Will my next new conversation still benefit from the cache?**

Usually not on its first turn. Prompt caching works by matching the beginning of a request exactly against content the API recently processed, and the system prompt and tool definitions sit at that beginning. A new Claude Code version typically changes one or both of them. The first conversation you start after upgrading therefore builds its cache from the top, with nothing earlier to read from. Resuming a conversation begun before the upgrade is a separate case: by default it keeps the system prompt it started with.